When a deploy's timing lines up with a metric change, the `incident-triage-runbook` skill in Anthropic's "Ship Your First Managed Agent" workshop (anthropics/cwc-workshops) prescribes a fixed sequence. The agent pulls that deploy's diff and reads it, checking it against the runbook's list of known failure patterns, titled "Things that have burned us". Only after that does it search the log. The runbook's wording for this fourth step is: "Then grep the log to confirm. Don't grep to fish."